Evaluations, tests that score output against defined success criteria, are how a team measures Claude's quality in a multilingual application. General evaluation methods apply, and they should be run for each language the application supports. A product offered in Korean, Spanish and Bengali would measure all three, because performance varies by language. Claude Platform's guide "Define success criteria and build evaluations" describes the methods.